Some values describe the physical instrument and stay the same between runs, such as the name "NanoDrop One", the serial number "SN001234" or the firmware "v2.1.3". When mapping to the Allotrope Simple Model (ASM), the Field Classification Guide in Anthropic's bio-research plugin (instrument-data-to-allotrope skill) assigns these to `model-number`, `equipment-serial-number` and `firmware-version`. The manufacturer goes to `product-manufacturer`, the device ID to `device-identifier` and the brand to `brand-name`. All six fields belong to the `device-system-document`.